**What goes under the `@beta_async_tool` decorator**

`@beta_async_tool` sits above an `async def` function that implements a custom tool for the Claude Managed Agents session tool runner, the Python SDK helper that executes allowed custom tool calls and sends their results. The function carries the same name as the custom tool on the agent, and it returns the tool's result. For an agent that declares a custom tool named `run_tests` with a `test_path` string input, the implementation is:

```python
from anthropic import beta_async_tool

@beta_async_tool
async def run_tests(test_path: str) -> str:
    return "All 42 tests passed."
```